**`skills` option (Claude Agent SDK for Python)**

`skills` is a `ClaudeAgentOptions` field of type `list[str] | Literal["all"] | None`, default `None`, that limits the main agent's skills. The string `"all"` enables every discovered skill, and a list enables the skills it names. Names must be exact. From Python Agent SDK 0.2.129, malformed and wildcard-form names raise a `ValueError` before the Claude Code process starts. When `tools` is also passed, that list has to include `"Skill"`.

```python
from claude_agent_sdk import ClaudeAgentOptions

options = ClaudeAgentOptions(
    tools=["Bash", "Skill"],
    skills=["my-skill"],
)
```